An organization owner in Claude for Government may notice that someone new from the organization's directory has not been added to the organization. A full seat tier is one cause. When automatic assignment gives a new directory person no seat because a tier is full, such as their group-mapped tier or the tier marked **New members start here**, that person isn't added yet. A free seat on some other tier does not help when the mapped or marked tier is the full one.